# Design note: placing instruction files for a Claude Agent SDK agent in a nested repository

**Setup.** Our agent runs with the `cwd` option, its working directory, set to `repo/services/billing`, and with `settingSources` set to `["project"]`. This note records where each `CLAUDE.md` file and rule file, the agent's persistent project instructions, should go.

```text
repo/
  CLAUDE.md
  .claude/rules/style.md
  services/billing/            <- cwd
    CLAUDE.md
    .claude/rules/testing.md
    migrations/CLAUDE.md
```

**Repository-wide conventions** go in `repo/CLAUDE.md`. It sits above `cwd`, and with the `"project"` source enabled, CLAUDE.md files in parent directories load at session start. The shared `style.md` is picked up too, since `.claude/rules/*.md` files in parent directories count as project rules.

**Service conventions** go in the root project file. The SDK accepts `<cwd>/CLAUDE.md` or `<cwd>/.claude/CLAUDE.md` for this, and we chose the first. The `testing.md` rule matches `<cwd>/.claude/rules/*.md`.

**Migration details** go in `migrations/CLAUDE.md`. A file in a subdirectory of `cwd` loads on demand instead of at session start, so anything the agent needs from the first turn must live higher up.

**Conflicts.** The levels add together, and a nearer file does not replace a farther one. The SDK applies no hard precedence between them, which leaves contradictory instructions to Claude's interpretation. We therefore keep the files free of contradictions, and where an override is intended, the more specific file says so outright. Should we later add the `"user"` source, the agent would see the user CLAUDE.md beside ours, and the service file would gain the line "These project instructions override any conflicting user-level defaults".